An `anthropic_access` event from Claude Platform's Access Transparency feature stands for a human at Anthropic viewing covered content. Machine handling is outside its meaning. Model serving, safety classifiers and abuse-detection pipelines all touch content during normal operation without producing this event, and Anthropic's automated safety systems work inside a secured pipeline that has no interactive human access. Automated processing can initiate exactly one kind of event, the `cmek_preserve` preservation record.